**Message-block breakpoints in a create request**

A `cache_control` breakpoint on a message block has one of two effects in a message thread (Claude API beta). Placed in the create request, the one that opens the thread, on a block before the last, it keeps working on every later turn. Placed on the last block of a request's `messages`, it writes the cache on that request. Either kind is fixed once sent: a continue request can't send an earlier message again, so the breakpoint can be neither moved nor removed.